**The Deel Plugin for Claude: An Overview**

Deel appears among the plugins in the Claude marketplace, where its tagline reads "Manage your global workforce, right in Claude." The plugin links Claude to a user's Deel account, and through that link the user can take action across their entire global workforce.

Deel's listing names five kinds of work that the plugin supports: managing contracts, tracking payments, handling time-off, running payroll calculations and querying HRIS data. HRIS stands for human resources information system. All five, according to the listing, are done in natural language, so the user states a request or a question in ordinary words.

On the matter of who the plugin is for, the listing gives a wide range of team sizes. It addresses anyone "managing a team of 5 or 5,000" and says that Deel brings people data and workflows directly into Claude. The benefits it claims are that users can ask questions, receive instant answers and reach decisions faster, and that this happens securely. These are the listing's own claims about the product.

The plugin's abilities are presented as named tools. Three of them concern the organization, its people and access:

- `get_current_organization`
- `get_custom_field_from_people_by_id`
- `create_worker_access_token`

Going by their names, the first retrieves the current organization, the second retrieves a custom field from people data using an ID, and the third creates an access token for a worker.